Claude Fable 5.2, Claude Mythos 5.2, Claude Opus 5.6 and Claude Sonnet 5.6 refuse a conversation whose history was edited and then replayed along with its thinking blocks, and they do so on every account. The Claude API reports a 400:

```
Invalid signature in thinking block ... bound to a different conversation
```

Five more models produce the identical error under preserved thinking: Claude Fable 5.1, Claude Mythos 5.1, Claude Opus 5.5, Claude Sonnet 5.5 and Claude Haiku 5.5. The trigger in both groups is a changed transcript sent back with thinking blocks from earlier turns.